**I keep seeing Anthropic say its agents have a "human touch." I'm new to all this, so what do they actually mean by that?**

The phrase comes from Anthropic's AI agents solutions page, where "AI agents with a human touch" is a heading about how Claude talks with people. The explanation under it is that "Claude's conversational style leads to true collaboration between AI agents and users." Put another way, Anthropic's argument is that the way Claude converses lets a person and an agent built on Claude work together. Anthropic credits the conversational style as the cause and names collaboration between agent and user as the result. This is Anthropic's claim about its own model.